**One security server for claude.ai, Cowork and Claude Code**

A single AI security server can rule on governed prompts across three products: claude.ai, Cowork and Claude Code. Claude sends the server signed requests and holds the prompt until it receives allow or deny. The organization configures how failures are handled, and each denial lands in the compliance Activity Feed. Claude Enterprise organizations got this arrangement in beta on August 5, 2026, under the name Inference hooks.